To compare several Claude models on her support-ticket test cases, Ingrid wrote nested loops that send one request at a time. Nobody needs the answers right away.

The Batch API lets her submit the whole comparison in one call, for half the usual price for input and output tokens. In the Python SDK, each request holds a `custom_id`, a label unique in the batch, and a `params` object with the model, token limit and messages. Here `MODELS` is her list of model names and `CASES` is her list of cases, each with an `id` and a `prompt`:

```python
batch = client.messages.batches.create(
    requests=[
        {
            "custom_id": f"{case['id']}_{model}",
            "params": {
                "model": model,
                "max_tokens": 1024,
                "messages": [{"role": "user", "content": case["prompt"]}],
            },
        }
        for model in MODELS
        for case in CASES
    ]
)
```

She collects the answers later, usually within the hour, and matches them by `custom_id`, since results can arrive in any order.